"It shouldn't belong to anyone in particular," reasons a developer wiring Claude into a brand-new lost-and-found chatbot for a city transit system. In the Claude Console's **Create key** dialog, she is about to leave her credential unattached to any account.

The option she is eyeing, **Not linked**, is the wrong pick. It sits under **Linked account**, the setting for who a Developer API key acts as. A Developer API key is the secret that lets code call the Claude API. **Not linked** creates a legacy workspace key, and legacy workspace keys shouldn't be used for new integrations.

Two other choices remain. Her own name, marked **(you)**, gives a personal key. A service account gives a service account key, which better matches her wish for a key not tied to a person, though only organization admins can pick one.